`caching` is a field on the advisor tool definition that enables prompt caching for the advisor model's own transcript across calls within the same conversation. The advisor tool is a beta Claude API feature that lets an executor model consult a higher-intelligence advisor model mid-generation. In Python, the `tools` list for a Messages API request looks like this:

```python
tools = [
    {
        "type": "advisor_20260301",
        "name": "advisor",
        "model": "claude-opus-5-6",
        "caching": {"type": "ephemeral", "ttl": "5m"},
    }
]
```